**When does a Claude Code tool_decision event have no classifier_verdict?**

*Q: Plenty of my `claude_code.tool_decision` events from auto mode sessions lack `classifier_verdict`. Is my collector losing data?*

Probably not. `classifier_verdict`, which needs Claude Code v2.1.301 or later, records what the auto mode classifier concluded about a tool call, and Claude Code leaves it off this OpenTelemetry event in several ordinary situations:

- An allow or deny permission rule settled the call.
- Claude Code approved the call in auto mode and never consulted the classifier.
- In Code Mode, the classifier's review of the code already covered the call.
- After repeated blocks, Claude Code showed a prompt and the user answered it.

A `-p` run without `--permission-prompt-tool` that denies a call after repeated blocks also omits it.